# Where a self-supplied tunnel CA key ends up: Helm and Docker Compose

An operator who gives a Claude Enterprise MCP tunnel a certificate authority (CA) plus its key hands that key to the deployment. On Kubernetes, read access to the namespace's Secrets exposes it. On Docker Compose, read access to `data/` does. For that reason the company CA stays out, and a replacement CA serves this tunnel only. Generate it in an empty new directory:

```bash
(umask 077; openssl req -x509 -newkey ec -pkeyopt ec_paramgen_curve:secp384r1 \
  -pkeyopt ec_param_enc:named_curve -nodes -sha384 -days 1825 -keyout ca.key -out ca.crt \
  -config <(printf '%s\n' '[req]' prompt=no distinguished_name=dn x509_extensions=ca \
    '[dn]' 'CN=MCP Tunnel CA' '[ca]' basicConstraints=critical,CA:TRUE,pathlen:0 \
    keyUsage=critical,keyCertSign,cRLSign subjectKeyIdentifier=hash))
```

Once an Owner has added it to the tunnel with you, the two platforms diverge.

**Helm keeps old and new side by side.** In every cluster, run `kubectl -n mcp-tunnel create secret generic <new-name> --from-file=ca.crt --from-file=ca.key`. Note the name currently in `certificates.caSecret`, swap in the new one, and force setup:

```bash
helm upgrade mcp-tunnel \
  oci://us-docker.pkg.dev/anthropic-public-registry/charts/tunnel:<chart-version>@<chart-digest> \
  -n mcp-tunnel \
  -f values.yaml \
  --set setup.force=true
```

Use the chart version and digest you recorded, and your install's name if it isn't `mcp-tunnel`. The new certificate is then live, beyond the reach of `helm rollback`.

**Docker Compose overwrites in place.** The old files in `data/own-ca/` are replaced, so copy the old `ca.crt` into your secrets manager with the old `ca.key` beforehand. Do that for the first run only, and hold both until the old CA is revoked, because a return to it depends on them. Then, in the deployment directory (the first host's, if there are added hosts):

```bash
sudo install -m 0400 -o 65532 -g 65532 /path/to/ca.crt /path/to/ca.key data/own-ca/ &&
  docker compose run --rm -T setup
```